**Lookup procedure: from a Claude model ID to its default thinking behavior**

Use these steps to learn what happens to earlier `thinking` blocks when a Claude API request leaves out `clear_thinking_20251015`, the thinking block clearing strategy of context editing (beta, header `context-management-2025-06-27`).

**Step 1. Confirm that context editing supports the model.** The supported IDs are `claude-haiku-4-5-20251001` and `claude-haiku-5-5`; `claude-sonnet-4-6`, `claude-sonnet-5`, `claude-sonnet-5-5` and `claude-sonnet-5-6`; `claude-opus-4-5-20251101`, `claude-opus-4-6`, `claude-opus-4-7`, `claude-opus-4-8`, `claude-opus-5`, `claude-opus-5-5` and `claude-opus-5-6`; `claude-fable-5`, `claude-fable-5-1` and `claude-fable-5-2`; and `claude-mythos-preview`, `claude-mythos-5`, `claude-mythos-5-1` and `claude-mythos-5-2`.

**Step 2. Find the cutoff for its class.**

- Opus: all prior thinking is kept from Claude Opus 4.5 onward. Claude Opus 4.1 and earlier hold thinking only for the turn in progress.
- Sonnet: the dividing line falls between Claude Sonnet 4.5 (turn in progress only, as for earlier versions) and Claude Sonnet 4.6 (everything kept, as for later versions).
- Haiku: Claude Haiku 4.5 and earlier hold only the current turn's thinking. Claude Haiku 5.5 and later keep it all.
- Fable and Mythos: every model keeps all prior thinking.

**Step 3. Compare the answers across the models in use.** Suppose an application sends short requests to `claude-haiku-4-5-20251001` and harder ones to `claude-opus-4-8`. The first keeps thinking only for the turn in progress, while the second keeps all of it.

**Step 4. Override the default.** Code that runs across multiple model classes should include `clear_thinking_20251015` and give `keep` an explicit value instead of depending on the per-model default.